A leading underscore in a Python name usually suggests a private attribute that callers should leave alone. That reading does not apply to the request ID on Claude API responses in the Anthropic Python SDK. The ID, taken from the `request-id` header, is exposed through a public property whose name happens to carry the prefix: `_request_id`. Writing `message._request_id` on the result of `client.messages.create(...)` is therefore ordinary use of the SDK's public interface.